**Q: I set an MCP tool to `always_ask`, but my `agent.custom_tool_use` handler is the only approval code I have. Is that enough for Claude Managed Agents?**

No, MCP and built-in tools arrive as different events. In the Managed Agents beta, when those tools ask for confirmation, your client must answer each `agent.tool_use` or `agent.mcp_tool_use` event whose `evaluated_permission` is `ask`. Add a branch to your event loop for those two event types.

Put a real decision in that branch. It's tempting to approve everything just to get the session moving, but a handler that allows every such call makes the `always_ask` permission policy behave like `always_allow`, and no call would ever be turned down.